Cooks using a sourdough coaching app ask Claude a question, walk away while the dough rests for forty minutes, and come back with a follow-up. The app relies on the API to remember the chat, and the developer needs to know how long that memory can be trusted.

The app uses message threads, a beta feature of the Messages API in which the API keeps the conversation so that later requests send only new messages. Two time limits apply. The application should plan for a thread to expire 5 minutes after the last response that the API stored. The API also deletes every thread no more than 1 hour after its last use.

The 5-minute figure is the one to design around, so a forty-minute rest should be treated as outlasting the thread. Threads are best-effort, and the app keeps the whole conversation so that it can send the full history when the cook returns.